Noor runs her company's Claude Code runners on Kubernetes and has two tickets open. In the first, a pod was killed while its runner was still draining, that is, finishing its sessions before exit. In the second, a session working on a heavy test suite failed with `Out of memory. The kernel killed`.

Both concern a Claude Code self-hosted environment, the public beta on Team and Enterprise plans that runs cloud sessions on runners inside a company's network.

For the pod killed mid-drain, Noor raises `terminationGracePeriodSeconds`. She doesn't need to guess the number, because the runner logs a value at startup, and the setting has to be at least that value.

For the session that failed with `Out of memory. The kernel killed`, the remedy is to give the runner more memory.